Skills are one of the ways to customize Claude Code, Anthropic's agentic coding tool. A skill packages a repeatable workflow in a form that your team can share. Typical examples are `/review-pr` and `/deploy-staging`. You create skills yourself, and they sit alongside `CLAUDE.md` instruction files and hooks among the customization options that Claude Code offers.